An opening and closing tag with nothing inside has two possible readings in a Compliance API transcript (Claude Enterprise only): text that Anthropic added was omitted, or nothing was omitted at all. The response has no field that marks an omission, whether partial or total, so the pair alone settles nothing. In Claude Tag and the new projects experience, one tag that can appear this way in a `text` block is `<system-note>`, used for notes to Claude about handling the message or changes in the session.